An organization that doesn't sign its developers in with Google Workspace can still follow the Google Cloud example deployment of Claude apps gateway. Google Workspace appears in that example only as a sample identity provider. The requirement is compliance with OpenID Connect (OIDC), and any provider that meets it can take Google Workspace's place. To make the swap, the organization edits one part of the gateway's configuration file, `gateway.yaml`: the `oidc` block. The rest of the example configuration stays the same.